**Why some projects appear without a name**

A collector receiving telemetry from Claude Desktop on third-party (3P), version 20.12914.0 or later, may show a `claude.project.id` with no readable label, and the ID alone reveals nothing about the project. Whether a name accompanies it depends on who made the project. A user-created project is named only when `userPrompts` is among the `otlpContentCapture` categories. A project published through `managedProjects` is always named in chats and tasks, using the administrator's chosen name, while its Code sessions send the ID alone. When present, the name is in `claude.project.name`.